An upstream MCP server whose hostname resolves to an address outside RFC1918 makes the proxy of a Claude Platform MCP tunnel (research preview) log `IP validation failed: <ip> is not a private address` under the default settings. That message comes from the third of three layers where a tunneled request can break. The first is the outbound connection to the tunnel edge and the second is the inner TLS between Anthropic and your proxy; check those before turning to the third, routing and IP validation.